Channel rules fall outside Claude Tag read-only mode, which refuses certain manual changes in claude.ai and Slack. A channel rule applies one Claude Tag Bundle in many channels at once. A person who sets one can give Claude that Bundle's access in a channel while the mode is on, so the mode isn't a complete lock on the access that Bundles grant. The Claude Tag API that goes with the mode is in beta and open to Claude Enterprise organizations only.